A graduate student on Claude's Free plan keeps running out of usage partway through an evening of thesis revisions. He has also noticed that his study hours seem to fall when everyone else is online, and he reads about new features that he would like to try sooner.

All three complaints match what the Claude Pro plan, a paid plan for individual consumers, adds. Pro gives more usage per session than the Free plan, so a sitting can go further. It gives priority access to Claude during high-traffic periods, and it provides early access to new features. Pro is not unlimited, though: it has a five-hour limit and a weekly usage limit, and Anthropic does not guarantee uninterrupted service. It is available in certain supported locations.